**I saw a "don't ask again" option when I ran `/deep-research` in Claude Code, but it's missing for the workflow Claude just wrote for me. Bug?**

No, that's intended. When the Claude Code CLI asks you to approve a dynamic workflow (a script that orchestrates many subagents), it offers **Yes, and don't ask again for `<name>` in `<path>`** only if you ran a bundled, saved, or plugin workflow by name. `/deep-research` is bundled, so it qualifies. A script that Claude wrote for the current task doesn't get the option.

Where the option does appear, choosing it starts the run and skips the approval prompt for that workflow in that project from then on.